Medium compaction thresholds span 50k to 100k tokens for `context_token_threshold`, the `compaction_control` key that decides when the Anthropic Python SDK's `tool_runner` (SDK 0.74.1 or later) condenses history into a summary. According to the November 24, 2025 Claude Cookbook, this range balances retaining context against managing its size. It suits multi-phase workflows that have fewer, larger natural checkpoints, and workflows whose tool calls are expensive.

```python
compaction_control={"enabled": True, "context_token_threshold": 50000}
```

These ranges are general guidelines for SDK-based compaction, and the cookbook recommends server-side compaction when the model is Opus 4.6.